**Identifying Managed Agents objects in Java after the v3 upgrade**

Code that distinguishes union variants through a visitor, or through `is*()` and `as*()` methods, needs no edit for the removal of single-member enums in Claude Java SDK v3. Code that read a required single-value field with `type()` does need one, since the release for API version `2026-10-21` removes that method from these beta classes. Wrap the expected string in a `com.anthropic.core.JsonValue` and compare it with the result of `_type()`:

```java
if (message._type().equals(JsonValue.from("agent.message"))) {}
```